Once a platform has ruled out a mark made under only the zero data retention (ZDR) terms, a customer feature stuck at `inactive` in Enterprise Frontier Safeguards (EFS) becomes a question for Anthropic. Which team to approach depends on the platform's situation. Those with an account team ask that team, and those without one reach the Anthropic sales team through https://claude.com/contact-sales.